**Q: Path to the Claude Desktop MCP config file? I switch between three operating systems.**

The file is named `claude_desktop_config.json` on all three, and only its folder differs:

- macOS: `~/Library/Application Support/Claude/claude_desktop_config.json`
- Windows: `%APPDATA%\Claude\claude_desktop_config.json`
- Linux: `~/.config/Claude/claude_desktop_config.json`

This JSON file tells Claude Desktop which Model Context Protocol (MCP) servers to run and how to connect to them. A server listed there, such as the Filesystem Server, starts automatically whenever you launch the application. If the file doesn't exist on a machine yet, the "Edit Config" button on the "Developer" tab of Claude Desktop's settings creates it.